**Q: XMemo's checkpoint skill adds each new checkpoint alongside the earlier ones for a project, correct?**

That is not how the listing describes it. The `checkpoint` skill in the XMemo plugin for Claude saves one verified XMemo working checkpoint for the current project, and the new checkpoint replaces the previous one. XMemo is a user-owned memory that Claude shares with other AI tools, and the purpose of the checkpoint is continuity: the next session or the next agent can continue from an exact next action. If you run `checkpoint` again on the same project, the checkpoint you just saved takes the place of the earlier one.